**Making a connector discoverable in Claude**

A developer who wants people to find an MCP (Model Context Protocol) server while using claude.ai on the web, Claude's desktop app, Claude's mobile apps, or Cowork needs the server listed. Listing depends on a review: the connector is submitted, and publication follows only when Anthropic has approved it. The place where approved connectors appear for people to find is Claude's directory.